15+ tickets reached Tennr's internal offer portal in about a month, Anthropic reported in September 2026. Among them were target bonus fields, self-service admin controls, a "Sign your offer here" banner linking to Dropbox Sign, and a benefits deep-dive section made from an uploaded PDF one-pager. A publicly exposed copy API was locked down the same day it was flagged, an Ashby import bug resetting equity on live offers was fixed, and a bug that briefly showed candidates incorrect variable comp drew an unrequested channel-wide notice. The portal's primary maintainer, which did this work, was Claude Tag, Anthropic's beta Slack teammate.